**Review notes: a Managed Agents web tool configuration**

A pull request configures a Claude agent in Managed Agents on the Claude API. It restricts the agent's `web_fetch` tool with `allowed_domains`, the list of the only hosts the tool may reach. The proposed entries are:

```
docs.example.com
example.org/reference
bücher.example
```

**Entry one passes.** `docs.example.com` is plain ASCII and has no path.

**Entry two must change.** `example.org/reference` carries a path, and Managed Agents forbids paths in any domain listed for `web_fetch`. The rule covers `blocked_domains`, the list of hosts a tool can never reach, as well as `allowed_domains`. It is a point where Managed Agents departs from the Messages API.

**Entry three must change too.** The letter ü is outside ASCII, and Managed Agents requires ASCII domains in both lists. An author used to the Messages API could miss this, since that API accepts Unicode entries, although it advises against using them.

**The beta header is missing.** Web domain restrictions are in Beta on Managed Agents, and requests must send the beta header value below:

```
managed-agents-2026-04-01
```

This is the single beta header the feature requires, and it applies to Managed Agents only. The author asked in a comment why a header is needed at all. Beta headers on Claude Platform grant access to experimental features and new model capabilities ahead of their arrival in the standard API, and this one covers Managed Agents.

**Verdict:** request changes to the second and third entries, and add the header.